An admin who was told that the Anthropic account team already granted access to Enterprise Frontier Safeguards (beta, Claude Platform) doesn't have to accept the terms. The claim is quick to verify: open platform.claude.com/settings/programs in the Claude Console and look for **Enterprise Frontier Safeguards**. For any organization that has access, the Programs page displays that entry together with a **Configure** button.